In "Mapping Your Current AI Use", an exercise from Claude Academy's AI Capabilities and Limitations course, the learner shares their list of AI tasks with Claude or any other AI assistant. The prompt to send is: "For each of these tasks, what's one way this could go wrong if I'm not paying attention?" The learner then checks whether the failure modes named feel relatable. If they don't, the suggested pushback is: "That doesn't match my experience. Here's what actually went wrong..."